**Q: On our server we opt into Claude beta features with beta headers. The Swift Foundation Models package is itself beta, so I assume it lets me set those too?**

It doesn't. The beta status of Claude for Foundation Models describes the package itself: it targets the server-side language model API that Apple introduced in the OS 27 betas, and its APIs might change. Beta headers are a separate matter, and they are on the list of features unavailable through the package, since Apple's Foundation Models provider protocol has no representation for them. The `headers` argument of the `.proxied` auth mode serves a different purpose: those headers go out on every request so that your own proxy can authorize the caller.